**I was told to freeze `tools` completely once Claude has produced thinking. Is there no slack at all?**

There is a little. The Claude API's preserved-thinking prefix check, which confirms that nothing before a replayed thinking block has changed, tolerates two changes to the `tools` array.

First, you can reorder it. Tools are compared as a set keyed by name, so sorting them alphabetically is harmless as long as each tool's definition stays the same.

Second, you can add a tool marked `defer_loading: true`, on the condition that nothing has referenced that tool yet.

Both allowances are narrow. Reordering is safe only for otherwise unchanged tools, and the addition rule applies only to a deferred, still unreferenced tool. In a review of what might invalidate thinking, mark these two as checked and fine.